`programs` is a field on a Claude API user profile that gives the end customer's status in each Anthropic program the API reports, such as the Cyber Verification Program. Attributing requests to the end customer doesn't involve it. Anthropic fills in `programs` itself, as it does `enforcement_status` and `enforcement_actions`, the two fields that show restrictions or bans Anthropic has open on the user profile. None of the three belongs in your create request.